**`roles/aiplatform.user` for Claude Code**

`roles/aiplatform.user` is the IAM role to assign for using Claude Code through Google Cloud's Agent Platform (formerly Vertex AI). It contains the permission Claude Code requires, `aiplatform.endpoints.predict`, which is needed both to invoke models and to count tokens. Where tighter access is preferred, a custom role holding only `aiplatform.endpoints.predict` is the alternative.